The first version of an aquarium's internal web page only displayed how Claude was configured in each Slack channel. Its developer then added a Save button, and every click ends in `403`, while the page itself still loads.

The page calls the Claude Tag API (beta, Claude Enterprise organizations only), where a key's scopes decide which requests it can make. Reads need `read:claude_tag` and changes need `write:claude_tag`. If `error.details.error_code` holds `api_key_scope_missing`, the key lacks the scope that the endpoint requires, and the message spells out the rule:

```text
the API key lacks the scope this request needs: `read:claude_tag` for a read, `write:claude_tag` for a change
```

For the Save button, the developer needs an Enterprise Admin API key with `write:claude_tag`. Displaying settings still depends on `read:claude_tag`. A `403` with another code has another cause, so the code is worth checking before swapping keys.